**Does the registry data type matter for Claude Desktop policy values, or will any type do?**

It matters, because Claude Desktop on Windows reads only certain registry value types, and policy values have to use them. If a configuration key is written as `REG_QWORD`, `REG_MULTI_SZ`, or `REG_BINARY`, you'll find a warning for that key in the app's log and in `managed-config.txt`, a file in the app's diagnostic report. Stay away from `REG_EXPAND_SZ` as well. Just one value of that type under `HKLM\SOFTWARE\Policies\Claude` disables user policy in `HKCU` while supplying no configuration of its own.